**We already run static analysis and some fuzzing on our C code. What gap is an agent supposed to fill?**

The Claude Cookbook's vulnerability detection agent (April 2026, built with the Python Claude Agent SDK) was designed around a weakness in each of those tools. Static analyzers raise so many false positives that reviewers give up reading the output. Fuzzers find nothing until someone has hand-written a harness for each entry point. The agent takes a different route: it reads the source with Claude Code's built-in `Read`, `Grep` and `Glob` tools, reasons about which inputs could corrupt memory, and writes up findings that a reviewer can act on. Running it against a real codebase requires authorization to assess that code.